**Decision guide: answering the practice question in the Legal Builder Hub cold start**

The first profile question in the Legal Builder Hub cold-start interview (anthropics/claude-for-legal) asks about practice area. It is the primary key for choosing a starter pack, the initial set of recommended skills, and it feeds `/legal-builder-hub:related-skills-surfacer`.

*If a standard category fits,* name it. Privacy counsel are recommended the privacy-legal plugin with any community DPA/PIA skills. Product counsel are recommended the product-legal plugin with community marketing-review skills.

*If the practice falls outside the categories,* say so. International arbitration, public international law, amicus-only work, academic consulting, pro bono panels, tribal courts, military justice and maritime practice are the skill's examples. In that case the cold-start-interview skill tells Claude to ask for a description in the user's own words, covering what the user does, for whom, and in which jurisdictions and forums. Claude builds the profile from that description and flags which template fields were filled, adapted or left empty. The skill gives its reason directly: "A profile built from a forced fit is worse than a sparse profile built from what's actually true."

*If the user works alone or on a small team,* the pack is lightweight and favors triage skills over full review skills.

*If the user writes their own skills,* the builder profile applies. It points to the raw registries and the skills-qa framework, since builders build and validate their own.

Two other answers also matter. Industry (tech, healthcare, finance or other) narrows the pack and filters results in `/legal-builder-hub:registry-browser`. The task the user does most lets the surfacer nudge them when a community skill exists for what they are doing.